**Word order in a filename decides whether it is picked up**

Two files in the same ordinary folder, `environment_staging.yaml` and `staging-environment.yaml`, are treated differently: only the first is recognized by name as a Managed Agents environment, since the kind has to come first. The accepted leading words are `agent` (as in `agent.md`), `environment`, `memory_store` and `deployment`. A file can also qualify through a top-level `type:` or by living directly inside `agents/`, `environments/`, `memory_stores/`, `vaults/` or `deployments/`, and any folder containing `SKILL.md` qualifies too. These are the checks that the Anthropic CLI's `ant apply` runs when it walks a directory.